Internal organizations that the Verification Portal creates for Enterprise Frontier Safeguards (EFS, in beta), the separate organizations for staff use of Claude, need their own credits or a contract before they can send requests. A second check applies to companies that also use US-only inference: confirm that every workspace in the new organization has that setting before any requests go out.